**I thought Claude Managed Agents was only on Anthropic's own API. We're an AWS shop. Can we use it, and is it out of beta?**

It is available beyond the first-party API, and it is in beta on all four supported platforms:

- Claude API
- Amazon Bedrock
- Claude Platform on AWS
- Claude Models on Google Cloud (Anthropic managed)

The beta header is `managed-agents-2026-04-01`.

If you choose Amazon Bedrock, some of the Managed Agents security settings are not available there or have other defaults, so check what differs before you apply the general recommendations. AWS's page "Security and IAM roles for Claude Managed Agents" covers what you secure on Bedrock.